# Runbook: investigating slow or odd Claude API calls from a Go service

Use this runbook when a service built on the Anthropic Go SDK shows unexpected behavior in its Claude API traffic. The steps run from the broadest view to the most invasive change.

1. **Look at traces.** The SDK emits one OpenTelemetry span per request that it sends, on the condition that the application has registered an OpenTelemetry tracer provider. If your observability platform shows no spans for these requests, confirm that the provider is registered and that spans are being sent to the platform.

2. **Capture the raw response of the suspect call.** Declare a `*http.Response` variable and hand its address to `option.WithResponseInto`. In this snippet, `params` is the call's `anthropic.MessageNewParams` value.

   ```go
   var response *http.Response
   message, err := client.Messages.New(ctx, params,
   	option.WithResponseInto(&response),
   )
   if err != nil {
   	panic(err.Error())
   }
   fmt.Printf("%+v\n", message.Content)
   fmt.Printf("Status Code: %d\n", response.StatusCode)
   fmt.Printf("Headers: %+#v\n", response.Header)
   ```

   Application logic keeps working on `message`, while `response` exposes the status code and headers.

3. **Reproduce with the debug option.** Add `option.WithDebugLog(nil)` to the call, which may help while you debug it.

4. **Change the HTTP layer if the earlier steps point there.** Two options exist for this. `option.WithMiddleware` adds request middleware. `option.WithHTTPClient` swaps the default `http.Client` for one that you supply. The swap matters for very long waits: the default client waits at most 10 minutes for response headers even when a request timeout is set, and passing your own client, such as `&http.Client{}`, lets the call wait longer.